**Once Access Transparency is on, it retroactively covers whatever Anthropic still retains for us, right?**

Don't rely on that. Access Transparency, which logs human access to your content by Anthropic personnel, applies from the time it is enabled for your organization or workspace. Older content still inside your retention window might generate events when accessed, but Anthropic gives no coverage guarantee for anything written before enablement.

There is also a short gap at the start: up to 2 hours might pass between enabling the feature and your content being covered. Use the enablement date as the start of reliable coverage, and allow for that possible delay on the first day.